To have an agent build a DCF model spreadsheet and revise it against Markdown criteria with a limit of five iterations, use Claude Managed Agents (beta) from the Python SDK. Open a session with your agent and environment IDs, then pass the task, rubric and limit as one event:

```python
session = client.beta.sessions.create(
    agent=AGENT_ID,
    environment_id=ENVIRONMENT_ID,
    async_tools={"type": "enabled"},
    title="Financial analysis on Costco",
)
outcome = {
    "type": "user.define_outcome",
    "description": "Build a DCF model for Costco in .xlsx",
    "rubric": {"type": "text", "content": RUBRIC_MD},
    "max_iterations": 5,
}
client.beta.sessions.events.send(session_id=session.id, events=[outcome])
```

This `user.define_outcome` event is delivered by `client.beta.sessions.events.send`.